Leaving `edit` available while requiring confirmation of its calls is possible in the Claude Managed Agents beta, and so is letting the calls run unconfirmed or having the server evaluate each one. The choice among these three is made tool by tool, so `edit` and `glob` can be handled differently in one agent. It is recorded in the tool's `configs` entry within the built-in toolset, under the field `permission_policy`.